The Agent SDK monthly credit, available to eligible Claude Pro, Max, Team, and Enterprise users starting June 15, 2026, can run out before a billing cycle ends. What follows depends on one setting. If usage credits are enabled, additional Claude Agent SDK usage flows to them at standard API rates. If they aren't enabled, Agent SDK requests stop until the monthly credit refreshes.